A holding company runs a separate claude.ai organization for each subsidiary. A developer building the group's usage dashboard wrote a loop that asks for cloud conversations one subsidiary at a time and stitches the answers together.

The loop is unnecessary. On Claude Enterprise, the Compliance API remote session list, `GET /v1/compliance/apps/sessions/remote`, returns metadata for sessions that run in the cloud, such as Cowork sessions started on web or mobile. It defaults to organization-wide scope. Leaving off `organization_ids[]` includes every claude.ai organization that the Compliance Access Key can read, so the group-wide view needs no organization parameter at all.

For a dashboard tab covering only some subsidiaries, he passes their IDs as `organization_ids[]` values. The parameter accepts up to 500 values and narrows the list to those organizations.